Mei freelances for two clients and belongs to a Claude organization for each. She linked her GitHub account months ago while working for the first client. Today she switches to the second client's organization to list their plugin and is told that GitHub isn't linked at all.

This is expected in the developer portal for Anthropic's directory (claude.ai/directory/manage). The portal uses the GitHub account connected to claude.ai in the organization she is submitting from, and it asks GitHub whether that account can push to the plugin's repository. A GitHub connection made in another Claude organization doesn't carry over.

While in the second client's organization, Mei selects **Connect GitHub** in the message **GitHub isn’t connected for this Claude organization**, connects an account that can push to the repository, and tries the action again.